How would a plant manager notice that the numbers on her screen are old? Her plant feeds its reporting from scheduled exports, meaning files such as a nightly CSV that a business system writes to a folder. If one of those jobs quietly stopped, a report could look normal while resting on outdated records.

The README of Claude for Manufacturing, a plugin in Anthropic's claude-plugins-official repository, answers with the principle "Freshness is a headline." Its example is an export that stopped running three weeks ago: the user is told at the top, not in a footnote. The manager would therefore meet the warning before the figures it affects. The README calls scheduled exports the plugin's designed path, not a fallback.

The project is a reference implementation that is not actively maintained or monitored, provided AS IS without warranty.